**The test account for Verified review of a Claude connector**

The test account for Verified review is the login that a reviewer uses for the hands-on test of a Claude connector that needs sign-in. It should be a test or sandbox account, not a real customer account, and the developer should have it ready before the reviewer emails to ask for access. The credentials must not be put in the developer portal. Community listings in the connectors directory don't need such an account.